**Q: Max people per breakout room, Zoom Windows Meeting SDK. How?**

Set two fields on the `BOOption` struct, which holds breakout room settings. The first, `IsUserConfigMaxRoomUserLimitsEnabled`, is set to true to enable the cap. The second, `nUserConfigMaxRoomUserLimits`, holds the number of users allowed per room. In Anthropic's knowledge-work-plugins repository, the Zoom plugin's breakout rooms example sets both and uses 10 as the limit. The struct is then passed to `SetBOOption` on `IBOCreator`, the interface for the Creator role that the meeting host receives, and the call returns a bool for success.

```cpp
BOOption option;

// User limits per room
option.IsUserConfigMaxRoomUserLimitsEnabled = true;
option.nUserConfigMaxRoomUserLimits = 10;

bool success = creator->SetBOOption(option);
```